The American Epilepsy Society had just received an abstract from the Epilepsy Foundation when David-Alexandre Jost, the Foundation's Chief Technology and Innovations Officer, spoke with Anthropic. If accepted, he said, it would put the Foundation on a panel in December about how empathy is required in a conversational chatbot like Sage, its Claude-powered assistant, and how important it is to ground one in content you own, with a team that can do the editorial process. Jost also hoped to join a technical panel at another conference on auditing the iterative process of improving a chatbot, with observability.